**Worked example: a status panel for a long-running agent**

A developer runs an agent with the Claude Agent SDK for Python and wants a panel covering context, tokens, rate limits, tasks and turn endings. Here is how she maps each row to an SDK feature.

For the context row she calls `get_context_usage()` on `ClaudeSDKClient`. Version 0.1.52 added this method for querying context window usage by category. She titles the panel with an ID of her own choosing, passed through the `session_id` option that `ClaudeAgentOptions` gained in the same version.

The usage row reads from `AssistantMessage`, where version 0.1.49 preserved per-turn `usage`. That release also added `RateLimitEvent`, a typed message, which feeds her rate limit row.

Task activity comes from three message subclasses introduced in 0.1.46: `TaskStarted`, `TaskProgress` and `TaskNotification`. They exist for better type safety when handling task-related events. Once a turn finishes, she shows `stop_reason` from `ResultMessage`, another 0.1.46 addition, to explain why the conversation turn ended.

Watching usage leads her to want a token budget, and the `task_budget` option from 0.1.51 was added for token budget management. From the same release she adopts `SystemPromptFile`, which supported the `--system-prompt-file` CLI flag, so that her system prompt can live in a file. She also adds Fork and Delete buttons backed by `fork_session()` and `delete_session()`, and pages through the session listing with offset-based pagination, all three from 0.1.51.

The latest release she depends on is 0.1.52, so she sets that as her minimum version.